A request to share a document could be routine collaboration or an impersonation attempt, and in a self-healing detection system the model's decision on such a case is distilled into the rest of the pipeline. An error at that point is therefore the most expensive kind. The model must study the miss and the classifier's reasoning to find a general principle, not a rule fitted to a single email. Anthropic's case study on Doppel calls this step diagnosis and gives it the highest bar for accuracy.